Steps 4, 5, 8 and 11 are where sign-off is needed. At step 4 the gate concerns the questions, at step 5 it is the bid/no-bid decision, at step 8 it is the design, and at step 11 it is release. Together these make up the four gates of Chain 1 in Claude for Manufacturing, as set out in the plugin's shared file `approval-gates.md`.